**Anthropic-operated Claude on an AWS bill**

An engineering group wants Anthropic to operate its Claude service but prefers to pay through AWS Marketplace. The offering that matches is Claude Platform on AWS. A different group wants AWS itself to be the operator, with Claude used inside the AWS security boundary, and its match is Amazon Bedrock. Both groups keep their existing account and billing.